**Test plan: a model matrix for a desktop automation product**

*Scope.* The product uses the Python SDK's computer toolset, which lets Claude operate a desktop from screenshots. It ships on Claude Platform on AWS and on Microsoft Foundry (hosted on Azure). The browser and computer use SDK toolsets are in beta on select models, and each platform's availability table, including these two, shows the Messages API as Beta. A matrix cell is scheduled only when the platform lists the model.

*Tier 1: portable models, run on both platforms.* Six models appear on every platform that supports the toolsets, which also makes them safe if a third platform is added:

- Claude Haiku 5.5
- Claude Sonnet 5 and Claude Sonnet 5.5
- Claude Opus 4.8, Claude Opus 5 and Claude Opus 5.5

The Haiku row can't be widened, since Claude Haiku 5.5 is the single Haiku model listed. Claude Opus 4.8 is likewise the sole Claude 4 series entry.

*Tier 2: on both targets but not universal.* Claude Sonnet 5.6. Foundry hosted on Azure lists seven models, fewer than any other platform, and they are the Tier 1 six plus this one.

*Tier 3: Claude Platform on AWS only.* Claude Opus 5.6 and Claude Fable 5.2, 5.1 and 5. Together with the seven above, these complete that platform's 11 models.

*Excluded.* Claude Mythos 5.2, 5.1 and 5. They are the only three of the Claude API's 14 models that Claude Platform on AWS lacks, and Foundry hosted on Azure doesn't list them either.

| Platform | Tier 1 | Tier 2 | Tier 3 | Cells |
| --- | --- | --- | --- | --- |
| Claude Platform on AWS | 6 | 1 | 4 | 11 |
| Microsoft Foundry (hosted on Azure) | 6 | 1 | 0 | 7 |